`ON_WORK_LOCK_DIR` is where `on-work.sh`, the per-work-item host script in the anthropics/claude-quickstarts NVIDIA OpenShell demo, keeps its per-session `flock` lock while a policy hook (the program in `ON_WORK_HOOK`) is deciding. The lock prevents a redelivered work item from replacing a sandbox in which another run is starting a worker. Three more variables accompany a hook. `SANDBOX_BASE_URL` is the API as the sandbox reaches it and defaults to `ANTHROPIC_BASE_URL`, `SANDBOX_MAX_IDLE` defaults to `60s`, and `SANDBOX_APP_LABEL` defaults to `shs-openshell`.